Priya runs operations at a furniture maker, where a dozen product launches overlap and each one waits on tooling, samples and shipping. Her teams already keep their plans in monday.com, and she wonders whether the assistant she uses every day can work with those plans too.

The Claude marketplace has a monday.com listing at claude.com/marketplace/plugins/monday, with an "Add to Claude" button. It offers monday.com project management and CRM (customer relationship management). The listing names what it covers: projects, tasks, portfolios, boards, workflows, milestones, dependencies, forms, dashboards, cross-project portfolio status and critical paths.

Three of these match Priya's problem closely. Dependencies and critical paths concern which work holds up other work, and cross-project portfolio status concerns how all of her launches stand together.